`request_id` is a field in Claude API error responses that helps with tracking and debugging. It sits beside the top-level `error` object, which always holds a `type` and a `message`. Errors are always returned as JSON:

```json
{
  "type": "error",
  "error": {
    "type": "not_found_error",
    "message": "The requested resource could not be found."
  },
  "request_id": "req_011CSHoEeqs5C35K2UUqR7Fy"
}
```

The API versioning policy allows the values within these objects to expand, and it allows `type` values that do not exist yet to appear.